**Q: I manage plugins through `client.organization.plugins` already, so I figured plugin marketplaces have the same full set of create, read, update and delete calls in the TypeScript SDK. Do they?**

They don't. The Anthropic TypeScript SDK lists no create or delete method for plugin marketplaces. On `client.organization.pluginMarketplaces` you can fetch a marketplace, update it, or list them:

```ts
// GET /v1/organizations/plugin_marketplaces/{marketplace_id}
await client.organization.pluginMarketplaces.retrieve(marketplaceID, { ...params });

// POST /v1/organizations/plugin_marketplaces/{marketplace_id}
await client.organization.pluginMarketplaces.update(marketplaceID, { ...params });

// GET /v1/organizations/plugin_marketplaces
await client.organization.pluginMarketplaces.list({ ...params });
```

`retrieve` and `update` share a path, take the marketplace ID first, and both return a `PluginMarketplace`. `list` returns a `PluginMarketplacesPageCursor`. The resource also has two validation methods, `validateArchive` and `validateRepository`.